`anthropics/anthropic-sdk-typescript` is the GitHub repository where developers can ask for more runtime environments for the Anthropic TypeScript SDK, by opening an issue or upvoting an existing one. Two client-side environments have a special status in this Claude API library. React Native is not supported at this time. Web browsers are on the list of runtimes, but they are disabled by default to avoid exposing API credentials.